A junior developer, Kofi, is asked to review what an integration contains before his team installs it. He opens one folder and wants to know where the instructions, the endpoint list and any runnable code are kept, and whether the next folder will look the same.

In the GitHub repository anthropics/claude-tag-plugins, which connects @claude (Claude Tag) to SaaS services, each service plugin follows the same structure:

```
<service>/
├── .claude-plugin/plugin.json   # Manifest
└── skills/<service>-api/
    ├── SKILL.md                 # How to connect and core operations
    ├── references/              # Full endpoint catalog, read on demand
    └── scripts/                 # Executable helpers (where present)
```

The manifest is `.claude-plugin/plugin.json`. Kofi reads `SKILL.md` for how to connect and the core operations, and `references/` for the full endpoint catalog, which is read on demand. Executable helpers live in `scripts/`, but only where present, so a service plugin may lack that folder.